# Three mistakes when restoring `X-Api-Key` in the C#, Java and PHP SDKs

Anthropic's SDKs for Claude API version `2026-10-21` deliver the API key as `Authorization: Bearer <key>`. Developers whose proxy reads `X-Api-Key` can send that header themselves, and each language has a detail to get right.

## C# (v13): adding the header and nothing else

`ExtraHeaders` puts the key in `X-Api-Key`, but a credential in `ANTHROPIC_API_KEY` or `ANTHROPIC_AUTH_TOKEN` can go out next to it. Setting `ApiKey` and `AuthToken` to `null` stops that:

```csharp
AnthropicClient client = new(
    new ClientOptions
    {
        ApiKey = null,
        AuthToken = null,
        ExtraHeaders = new Dictionary<string, string> { ["X-Api-Key"] = apiKey },
    }
);
```

## Java: keeping the `apiKey` call

`apiKey` on the `AnthropicOkHttpClient` builder now produces a bearer token. `putHeader` is meant to replace that call, not accompany it:

```java
AnthropicClient client = AnthropicOkHttpClient.builder()
    .putHeader("X-Api-Key", apiKey)
    .build();
```

## PHP: copying the C# approach

The PHP client has `extraHeaders`, yet it is the wrong tool. When a request brings its own `extraHeaders`, they replace the client's. Every endpoint under `$client->beta` that needs a beta header brings them, so a client-level `X-Api-Key` would be lost on those calls. A middleware, a function that edits the request before passing it to `$next`, does the job:

```php
use Anthropic\Client;
use Psr\Http\Message\RequestInterface;
use Psr\Http\Message\ResponseInterface;

$sendXApiKey = fn (RequestInterface $request, callable $next): ResponseInterface => $next(
    $request->withoutHeader('Authorization')->withHeader('X-Api-Key', $apiKey)
);

$client = new Client(apiKey: $apiKey, requestOptions: ['middleware' => [$sendXApiKey]]);
```

Unlike the C# and Java versions, the PHP client still gets `apiKey`, and the middleware removes the resulting `Authorization` header.